**Dual-era MCP client and legacy server over stdio**

A dual-era Model Context Protocol (MCP) client handles both modern revisions (`2026-07-28` and later, which use per-request `_meta`) and legacy ones (`2025-11-25` and earlier, which open with `initialize`). Over stdio, it works with a legacy server. The client first probes with `server/discover`. From a legacy server that probe returns a non-modern error or times out, and the client then falls back to the `initialize` handshake.